A software company's support bot should read only the company's own site and docs, yet customers paste links to all sorts of forums. The developer has been stripping foreign links from messages by hand.

Claude's web fetch tool, which retrieves pages during a Messages API request, has two optional domain lists for this. `allowed_domains` names the only domains Claude may fetch from. `blocked_domains` works the other way and names domains it must never fetch from. A tool definition takes one or the other, because the two cannot be combined.

Since the support bot has a short list of trusted sites, the allow list fits:

```json
{
  "type": "web_fetch_20250910",
  "name": "web_fetch",
  "allowed_domains": ["example.com", "docs.example.com"]
}
```

A bot that may read widely but must avoid one host would use `"blocked_domains": ["private.example.com"]` in its place.